The support director at a travel booking service is tired of watching odd requests land in her staff's queue, and she asks whether any vendor's agents already handle that sort of traffic for real companies. Delight.ai is one she can look at. In Anthropic's case study, Clara Park, a software engineer on Sendbird's AI/ML team, says Delight.ai deploys AI agents for companies like Mixpanel and for on-demand services across retail and travel. The work is high in volume. Park lists subscription changes, order support, and "the kinds of edge cases that used to get escalated to a human." Claude is one of the primary models powering those agents, she adds, so the director can compare that list of conversation types with her own queue.